`contact_center_engagement:read:admin` and `contact_center_engagement:write:admin` are the pair of Zoom classic OAuth scopes for contact center engagements listed in the Zoom plugin's classic scopes reference in anthropics/knowledge-work-plugins. The read scope, "View all contact center engagement information", has two associated APIs: Poll an engagement recording's status and Get an engagement's survey. The write scope, "Manage all contact center engagement information", has three: Control an engagement's recording, Update an engagement and Start an engagement.